**Can this paused Claude turn go on?**

A response has just stopped, and the application must choose between sending a resuming request and doing something else. With the Resumable Messages beta on the Claude API, only one answer permits a resume: the type `available`, which arrives with a token. A client may instead see `unavailable` or, after a refusal, `available_on_other_model`, and types that don't exist yet can be added. Testing for `available` stays correct in all of those cases. The field that holds the answer is `stop_details.resumption`.